How well a retailer's systems hold up over the holidays counts toward its readiness for AI. Auto-scaling with proven Black Friday/Cyber Monday performance is worth 5-6 points on a six-point scale, and some cloud infrastructure with planned capacity is worth 3-4. Systems that strain during the holidays and have to be scaled manually get 1-2. Anthropic's Enterprise AI Transformation Guide for Retail calls this dimension of its readiness matrix peak season resilience.